A hotel chain has two jobs on Sonnet 5.5 through the Claude API: a front-desk agent that begins every reply by looking up a reservation, and a tool that writes long incident reports. The developer cut up-front reasoning on the front-desk agent and saw no speedup.

That result is expected. Sonnet 5.5's `thinking: {"type": "between_tools"}` setting skips the thinking before a reply's first output and keeps a lighter amount between tool calls. It saves time only when a reply would otherwise open with a long think. An agent whose replies always start with a lookup has no up-front thinking to skip.

The report writer is the better candidate, because a long written reply is where the setting makes a bigger difference. It works only at `high` effort or below, and the speed can cost accuracy, so the developer should grade the reports on an eval.